**Pre-launch checklist: the system prompt of a Claude persona**

Use this list before shipping a role-based application on Claude. The running case is a cooking school's assistant that speaks as a retired baker, compared with AcmeBot, Anthropic's role prompting example for an enterprise chatbot.

1. **The role is defined in the system prompt.** Character consistency has to be prompted for on purpose, and the system prompt's statement of role and personality is the base that consistent responses build on. A baker persona mentioned only in passing does not meet this item.

2. **The opening says who Claude is.** AcmeBot's first words are "You are AcmeBot, the enterprise-grade AI assistant for AcmeTechCo." The baker's prompt can start the same way, with a name and the school it works for.

3. **Duties are concrete.** AcmeBot is told to analyze technical documents, with TDDs, PRDs and RFCs named, and to provide actionable insights for engineering, product and ops teams. An equivalent for the baker would be explaining recipes and diagnosing failed loaves for beginners.

4. **Tone has its own line.** In AcmeBot's case the instruction reads "Maintain a professional, concise tone". The baker might be asked for a patient, unhurried manner.

5. **The character has depth.** Check for personality, background, and specific traits or quirks, since that level of detail helps Claude emulate the character and generalize its traits. Forty years of early shifts and a firm preference for weighing flour both qualify.

6. **Likely situations come with expected responses.** A list of common scenarios in the prompts, each paired with a reply, prepares Claude to stay in character across varied questions.